Understanding where an acquired company starts comes before any levers are planned. That means reviewing its revenue, EBITDA and margins today, how it is organized and what it can do, the main operational metrics for each function, where the management team is strong or has gaps, and quick wins that diligence already surfaced. This baseline assessment opens a six-step workflow that continues with value creation levers, an EBITDA bridge, a 100-day plan, a KPI dashboard and the output. The workflow belongs to value-creation-plan, a private equity skill in Anthropic's anthropics/financial-services repository.